**How do I tell what kind of errors my Claude Code self-hosted orchestrator hits when it calls Anthropic?**

Two counters cover this, both labeled by `error_kind` with the values `transport`, `timeout`, `5xx`, `429`, and `4xx`.

`claude_code_self_hosted_orchestrator_poll_errors_total{error_kind}` is the cumulative count of failed polls (PollSpawnHints failures). All five series exist from process start, so alert when the rate is above zero:

```
rate(claude_code_self_hosted_orchestrator_poll_errors_total[5m]) > 0
```

`claude_code_self_hosted_orchestrator_nack_errors_total{error_kind}` counts spawn failures that the orchestrator couldn't report to Anthropic, labeled by why the report failed. It requires Claude Code v2.1.348 or later.

The orchestrator is the optional autoscaling process that starts runners as sessions queue in a self-hosted environment, a public beta on Team and Enterprise plans.